**Q: I set CLAUDE_CODE_PROCESS_WRAPPER and now a process won't start at all. Shouldn't Claude Code just ignore a bad value and carry on?**

No, the refusal is deliberate. `CLAUDE_CODE_PROCESS_WRAPPER` is an environment variable that names a launcher, a program that Claude Code processes are started through. If the variable is set but its value is unusable, Claude Code declines to start the affected process instead of running it unwrapped. The configuration error begins with the variable's name and then gives the reason, for example:

```text
CLAUDE_CODE_PROCESS_WRAPPER: launcher `/opt/corp/launcher` is not an executable regular file
```

Read the text after the colon to see what is wrong. In this example the path `/opt/corp/launcher` needs to point to a regular file that can be executed.